**Counting plugin downloads from activity events gives odd totals**

*I tallied archive-access events against our downloader's log. Company plugins show zero, and there are no names anywhere.*

Both results are expected. The Compliance API Activity Feed can record a `claude_plugin_archive_accessed` event when a **member-owned** plugin's archive is downloaded through the Claude Enterprise Plugins API, and each repeat download can add another. Downloads of organization-owned plugins' archives are not recorded.

The event uses IDs only: the key (as `api_actor`), the plugin, its marketplace, the version and the owning member.

Even for member-owned plugins the tally can fall short, because the API returns the files whether or not the feed records anything. Don't treat the feed as a complete list of downloads.